An Anthropic workspace either stores its own override for a rate limit or falls back on the organization's value. Terraform marks the first case `workspace` and the second `organization`. The second case appears only with `include_inherited` set to `true`, and `value` then matches `org_limit`. The attribute that carries this marking is `source`, in each `items.limits` element of the `anthropic_workspace_rate_limits` data source.

```hcl
data "anthropic_workspace_rate_limits" "with_inherited" {
  workspace_id      = "<workspace ID>"
  include_inherited = true
}
```